Getting Claude Code's classic renderer while the saved `tui` setting still selects fullscreen rendering, a research preview, takes an override that outranks the setting. The override has no effect on background sessions reached through `claude attach` or agent view, which always render fullscreen. For other sessions, setting the environment variable `CLAUDE_CODE_DISABLE_ALTERNATE_SCREEN` to `1` forces the classic renderer:

```bash
CLAUDE_CODE_DISABLE_ALTERNATE_SCREEN=1 claude
```